# Worked example: a feedback survey with Jotform's Survey Builder for Claude

Suppose a workshop organizer wants to learn what attendees thought of an event. Survey Builder, the Claude plugin made by Jotform Inc., has a component for each stage of that work.

**1. Connecting.** The plugin connects to `mcp.jotform.com`. The organizer connects a Jotform account, which makes it possible to work with the forms that the organizer can access.

**2. Starting from an idea.** No survey exists yet, so the right component is `create-survey`, which creates a new styled survey from an idea. Here the idea is a short feedback survey about the workshop.

**3. Revising.** After reading the draft, the organizer wants to reword one question, move another to the end and adjust the look. Because the survey now exists, these changes fall to `edit-survey`, which changes questions, order or design.

**4. Publishing.** Editing does not include publication. The organizer turns to `share-survey`, which manages survey collection, including publication, and shares the checked respondent link.

**5. Closing.** When the organizer wants collection to end, `share-survey` is again the component to use, since closing a survey belongs to it rather than to `edit-survey`.

**6. Reading the answers.** With `survey-results`, the organizer explores the survey responses. It covers ratings, recommendation scores and themes, as well as individual replies, so the organizer can look at themes and also read what a single attendee wrote.